**Q: I'm a developer on our company's Claude Team plan. What should I ask my manager to do so that we get the included API credits?**

First confirm that your manager holds two roles. On the Team plan, they must be the Primary Owner or an Owner. In the Claude Console organization that will receive the credits, that same person needs the Admin or Billing role.

With both in place, ask them to open **Organization settings > Billing** on claude.ai, go to the **API credits** section, and select the Console organization. Linking it accepts the program terms. Tell them exactly which organization your team builds in, because the plan links to only one and your team can't change the link without contacting support.